All of a newsroom's fact-checking workers now run on a fresh credential. The developer wants to shut off last year's, but he never wrote down its identifier.

With self-hosted Claude Managed Agents, an environment key (the credential that polling workers use) is revoked by ID. The admin CLI's `list-keys` command finds the ID and takes the same `-base-url`, `-env`, and `-key-file` flags as `mint-key`:

```bash
echo "$ANTHROPIC_API_KEY" | ./cma-server-admin list-keys \
  -base-url http://127.0.0.1:8400 -env env_01595EKxaaTTGwwY3kyXdtbs -key-file -
```

He then passes the old key's `etok_...` ID to `revoke-key`:

```bash
echo "$ANTHROPIC_API_KEY" | ./cma-server-admin revoke-key \
  -base-url http://127.0.0.1:8400 -env env_01595EKxaaTTGwwY3kyXdtbs \
  -key-id etok_01AbCdEfGhIjKlMnOpQrStUv -key-file -
```

`ANTHROPIC_API_KEY` holds the server API key, and the local address needs a port-forward. Revocation should wait until no worker uses the old key, since any that does gets a `401` error.